Step 2 of the board-minutes skill in Anthropic's corporate-legal plugin covers attendance. Claude asks for the attendee list, or offers to pull it from the calendar invite if the connector is authorized. The board composition stored in `~/.claude/plugins/config/claude-for-legal/corporate-legal/CLAUDE.md` is the starting point for directors. From there Claude asks who was actually present, who was absent, and whether any absent directors had advance notice. It also asks who chaired the meeting and who acted as secretary.